# Decision guide: how should a member's skill or plugin reach your Claude organization?

On Claude Team and Enterprise plans, a member can save a Claude Science pipeline as a skill, or bundle several skills and their connectors into a plugin. There are two ways to get it to colleagues, and the organization-wide way includes a further choice.

## Chosen teammates or everyone?

**Sharing** suits a few named people. The member selects **Share** and adds teammates. Those who turn the skill on receive the member's updates.

**Adding it for the whole organization** suits something every member should have. An Owner does this, and it becomes possible only once the member has published the skill or plugin. Updates work differently on this route: edits the member makes afterward reach everyone only when the member publishes again.

## Optional or always on?

The Owner makes this choice in **Organization settings > Plugins**. Each item there has a menu at the end of its row. On the published copy's row, the Owner opens that menu and selects **Default access**.

| What you want | Option |
|---|---|
| Members can switch it off | **Added by default** |
| It stays on | **Required** |

A lab might choose **Added by default** for a figure-formatting skill that some members won't use, and **Required** for a quality control pipeline the lab wants kept on.

## If your settings look different

Some organizations have a single **Plugins & skills** page. In that layout, the Owner works in its **Policy**, **Requests**, and **Inventory** tabs, and the two choices are **Installed by default** and **Required**.